Suppose you are on a Claude Team or Enterprise plan, you open Add on the plugins page to upload a file, and Upload plugin is missing from the menu. The person to ask is an Owner of your organization, because Owners decide whether members can add their own plugins. The same role determines the plugin sources visible to members, among them which Anthropic sources the organization includes.